**I started Claude Code inside packages/api/. Why can't it update the shared types in the folder next door?**

Starting Claude Code from a subdirectory such as `packages/api/` lets Claude read and write files within that directory. A sibling package sits outside it. When a task changes code across packages, for example updating a shared type that both `api` and `web` import, you need to grant access to the sibling directory.

One way is to pass the `--add-dir` flag at launch:

```bash
claude --add-dir ../shared
```

Another is to list the sibling under `permissions.additionalDirectories` in `packages/api/.claude/settings.json`. After either step, Claude can read and edit the files in `packages/shared/` while it works from `packages/api/`.